**`networkPolicyManagement: Unmanaged` and Claude Managed Agents sandboxes**

`networkPolicyManagement: Unmanaged` is what the `cma-sandboxes` Helm chart relies on the Agent Sandbox controller to honour. The chart, which installs self-hosted Claude Managed Agents sandboxes on Kubernetes, turns off the network policy that the controller manages and ships a policy of its own. If a controller release stops honouring the setting, what a sandbox can reach changes.

```yaml
networkPolicyManagement: Unmanaged
```